Copying a long secret from a browser tab into a terminal is the step Mateus keeps fumbling while he prototypes a tide-chart explainer for a surf school. He would rather log in the way he does on a website and have his script simply work.

The `ant` CLI, the command-line tool for Claude Platform, handles this with a single command once it is installed:

```bash
ant auth login
```

His browser opens. Because this is his first sign-in, he selects an organization, a step that appears only for people who belong to more than one, and then a workspace. From then on the Anthropic SDK and the CLI use those credentials automatically.

There is one exception to watch. The automatic use of the sign-in holds unless the `ANTHROPIC_API_KEY` environment variable is set, so Mateus checks that his shell has no leftover value there.